A film festival's Java submission tracker sends director statements to Claude along with a JSON schema. The call succeeds, but printing the whole response object shows a list of content blocks, and the developer needs a tree she can query. Next month the layout will also grow lists of cast members.

With structured outputs, Claude's schema-shaped JSON arrives as the text of a text content block. The Claude Java SDK reaches the first such block with a stream, and Jackson reads the string as a `JsonNode`:

```java
String json = client.messages().create(createParams).content().stream()
    .flatMap(contentBlock -> contentBlock.text().stream())
    .findFirst()
    .orElseThrow()
    .text();

JsonNode film = new ObjectMapper().readTree(json);
```

The `flatMap` step keeps the text blocks, and `orElseThrow()` fails if there are none. For the cast lists, the `anthropics/anthropic-sdk-java` repository has a more extensive sample, `StructuredOutputsRawExample.java`, which builds a nested raw schema with arrays and descriptions.